**Q: New to the Claude Tag API here. A channel shows `reply_mode` as `null`. Does that mean Claude stays silent?**

No, `null` means that the Slack channel stores no reply mode, the setting for how Claude takes part in it. In a read of what applies, made with the query parameter `include_inherited` set to `true`, the setting's source is `{"type": "default"}`.

Claude uses `automatic` in that channel, reading it and replying when it can help, with two exceptions. A mode that a person chose in Slack still applies. A channel that a person attached to an on-call setup before Claude's first use can start at `always_awake`.

The Claude Tag API is in beta and available only to Claude Enterprise organizations.